**How do I shut down my local self-hosted Claude Managed Agents setup without losing my agents?**

If you started self-hosted Claude Managed Agents with Docker Compose, go to the terminal that you keep for `docker compose` commands and run:

```bash
docker compose down --remove-orphans
```

This stops the Compose stack, the single-machine development setup made up of the server, its PostgreSQL database, and the workers that run each session in a sandbox container. The command deletes the containers. It leaves the database in place, along with the volumes that hold your sessions' files, so your agents and sessions aren't erased. Removing that data is a separate step, which starts by adding `-v` to the same command.